**Q: I open everything as a draft first. Is that why PR Steward ignores my pull requests?**

Yes, draft status is one of the reasons that PR Steward, the Claude Code feature for GitHub pull requests, doesn't start. The direct fix is to mark the pull request ready for review.

Since drafts are part of your normal routine, also look at the **Include your draft PRs** option, which is the PR Steward option for work on drafts.

If you mark the pull request ready and PR Steward still doesn't start, something else is in the way. Check whether the pull request comes from a fork, whether its description contains `<!-- claude-pr-steward-disable -->`, and whether another Claude session in your Claude organization is already watching it.